To get structured answers from a user, a Model Context Protocol (MCP) server can send the client a schema describing the data it wants. The client turns that schema into an input form, then checks the user's response against it. This way of gathering input is form mode. It belongs to elicitation, the MCP feature for requesting information from users on demand, which has just two modes: form mode and URL mode.